**I read that self-hosting Claude Managed Agents is the exception to the data-handling restrictions. So a self-hosted setup clears both ZDR and HIPAA, right?**

No, you've stretched the exception too far. It is stated for zero data retention (ZDR): Claude Managed Agents is not ZDR eligible, except for self-hosted Managed Agents under Legacy ZDR. Even there, self-hosting is only part of the condition, since Legacy ZDR must apply as well.

HIPAA is a separate status with no exception attached. Managed Agents is not eligible for HIPAA, and that covers all of its sub-features. Treat the two as independent questions when you look at the `/v1/agents`, `/v1/sessions` and `/v1/environments` endpoints of this beta product.